**Q: MCP rolling upgrade, third tool call: what goes in it, and does the leftover `google_login` answer cause trouble?**

In the rolling-upgrade workflow of SEP-2322 (MCP's Multi Round-Trip Requests proposal, created 2026-02-03), the old server version requested `github_login` and `google_login`. The new version then requested `microsoft_login` and saved the `github_login` answer in `requestState`, an opaque string the client carries. The third call holds two things: the `microsoft_login` answer in `inputResponses` and the echoed `requestState`. The server reads GitHub details from the state and Microsoft details from the input responses, which gives it everything required to return a complete result. The `google_login` answer sent on the second call is no longer needed and doesn't matter. Protocol changes made after the SEP became Final appear in the current specification.